An onboarding wiki at a surveying firm teaches new hires to add a site report to a Claude session from the terminal. The editor is shortening the example command, while veterans ask whether the longer version saved in their shell aliases will break.

Both forms work in v2 of `ant`, the command-line tool for the Claude API, whose 2.0.0 release is the first to use API version `2026-10-21`. On the beta command `ant beta:sessions:resources add`, the `--type` flag is optional. It can take just one value there, `file`, so v2 sends that value when the flag is absent. The wiki can leave the flag out for anyone running v2. Aliases that still include `--type file` keep running, and their owners have nothing to change.